To learn what level of access a session share granted, read the record of its creation in the Claude Compliance API's `GET /v1/compliance/activities` feed: the `session_share_created` activity reports it in `access_level`. To learn why a share was later revoked, read the revocation record instead, where the `session_share_revoked` activity explains it in `reason`. Neither value is guaranteed, because each of these string fields may be left out of the activity or returned as null.